**Half price for work that can wait**

A workload that doesn't need an immediate answer can be billed at 50% off on every token, in exchange for asynchronous processing within 24 hours. The prompts and responses use the same tokens as they would synchronously; what changes is how and when the results are delivered. On the Claude Platform this trade is made through the Batch API, which accepts a set of requests together and suits non-interactive jobs.